**Q: How does the S&P Global earnings preview skill guard against arithmetic mistakes?**

A: Through its Calculation Integrity Rule. The `earnings-preview-single` skill, in the S&P Global plugin of Anthropic's `anthropics/financial-services` repository, requires each step of a multi-step calculation to be written out explicitly, with intermediate results verified before the next step uses them. It lists implied quarterly figures from annual guidance, LTM P/E (the price-to-earnings ratio over the Last Twelve Months), year-over-year (y/y) growth rates and segment y/y changes. If the report states A + B + C = X, X must be checked before entering another formula, and an appendix sum that doesn't equal its components makes the report wrong. When in doubt, Claude should recompute from raw data rather than reuse an earlier intermediate.